**Glossary: five names in Claude API Go code**

These terms appear early in work with Anthropic's Go SDK for the Claude API.

**`anthropic.Model`.** The type of a request's `Model` field. It is an alias for `string`, which is why a quoted id such as `Model: "claude-opus-5-6"` compiles as written.

**`option`.** A package separate from the main one, imported as `"github.com/anthropics/anthropic-sdk-go/v2/option"`. Its functions produce arguments for `anthropic.NewClient`. `option.WithHeader` attaches a header. `option.WithAPIKey` supplies an explicit API key and is reserved for cases where one particular key has to be injected.

**`client.Messages.New`.** The method that sends a basic message request. It takes a context and an `anthropic.MessageNewParams` value, and it returns a response and an error. The basic pattern deals with the error first:

```go
response, err := client.Messages.New(context.Background(), params) // params is an anthropic.MessageNewParams
if err != nil {
    log.Fatal(err)
}
```

**`response.Content`.** The place where Claude's reply arrives. It holds blocks, not a single string. Calling `AsAny()` on a block gives a value to type-switch on, and the `anthropic.TextBlock` case exposes the words in its `Text` field:

```go
for _, block := range response.Content {
    switch variant := block.AsAny().(type) {
    case anthropic.TextBlock:
        fmt.Println(variant.Text)
    }
}
```

**`BetaToolRunner`.** The Go SDK's support for tool use, which is in beta. It should not be confused with the Agent SDK, which is not yet available for Go. A Go developer has the Claude API itself plus this beta tool use.